**How many token endpoints does my AKS pod have to call before it can talk to Claude?**

*I'm drawing up the outbound calls for a pod that uses Entra Workload Identity. I counted one, to Anthropic. A colleague says two.*

Your colleague is right about the Entra Workload Identity path. Hop one goes to Microsoft Entra ID: the pod takes the Kubernetes-projected service account token from the file at `AZURE_FEDERATED_TOKEN_FILE` and submits it to `https://login.microsoftonline.com/<TENANT_ID>/oauth2/v2.0/token` as a federated `client_credentials` assertion. Entra returns an access token. Hop two trades that Entra access token at Anthropic's `POST /v1/oauth/token` for a short-lived Anthropic access token, which the pod uses for Claude API calls.

A different setup skips Entra and presents the projected token directly, but it registers the AKS cluster's OIDC issuer with Anthropic instead of your Entra tenant.